**Q: I'm new to analytics. When Claude looks at a numeric column using Anthropic's Data Analyst plugin, what is it supposed to tell me about that column's distribution?**

The plugin's statistical-analysis skill tells Claude to characterize every numeric distribution it analyzes on five points. The first is shape: normal, right-skewed, left-skewed, bimodal, uniform or heavy-tailed. The second is center, meaning the mean, the median and the gap between them.

Spread comes third, given as the standard deviation or the interquartile range (IQR, the distance from the 25th to the 75th percentile). The fourth point is outliers, both how many there are and how extreme they are. The last is bounds, which asks whether the metric has a natural floor such as zero or a natural ceiling such as 100%.